A small business owner's first `cash-flow-snapshot` run should still happen when their QuickBooks profile lacks a business name or an industry. To keep that run from being dropped, Claude is told to gather the missing details and write the business name from the first onboarding interview question into QuickBooks with `quickbooks-profile-info-update` beforehand. The trigger is the `profile_info_required` status, and the instruction comes from the `smb-onboard` skill in the Small Business plugin by Anthropic.